A bakery owner keeps her books in QuickBooks and takes card payments through Square and online orders through Shopify. At the end of each month she wonders whether the money her processors paid out matches what her books say.

The month-end-prep skill in Anthropic's small-business plugin, found in the GitHub repository anthropics/knowledge-work-plugins, is written for this job. It reconciles an accounting ledger (MYOB, NetSuite, QuickBooks, Xero or Zoho Books) against settlements from PayPal, Shopify, Square and Stripe. Along the way it flags transactions that need attention, suspicious duplicates and missing receipts. It then writes a plain-English narrative of the profit and loss (P&L) and exports a close packet made of an xlsx file and a one-page PDF. The plugin does not provide financial or tax advice, so she should review the outputs, with a qualified professional where appropriate.